Developers working in Claude Code who want help with an application's slow waits on the Claude API have a dedicated command available. It is supplied by the Claude API skill, and it targets latency, which is the time between a model receiving a prompt and finishing its output. Inside Claude Code, the text to enter is the following:

```
/claude-api latency-optimize
```